An IP allowlist in the Claude Console, a beta feature, restricts the places from which an organization's API keys work. The organization lists the network addresses it permits, and any request to a covered service that arrives from an address outside that list is refused. The refusal applies to covered services. Anthropic says that if a key leaks, this behavior makes the key much harder to use.